A finance analyst asks Rahul which cloud account pays for the bucket that Anthropic writes the company's inference data to. Rahul has only the storage's ID and needs the account, the bucket name and the region.

The `provider_config` attribute of the `anthropic_beta_external_storage` data source, in the Anthropic Terraform provider (public beta), holds those details in nested `aws` and `gcp` attributes. `provider_config.aws` has `account_id`, the 12-digit ID of the AWS account that owns the bucket, `bucket_name` without `s3://`, and `region`, the bucket's AWS region. `provider_config.gcp` has `bucket_name` without `gs://`, `project_number`, the number of the Google Cloud project that holds the bucket, and `region`, the bucket's Google Cloud region.

Rahul reads `provider_config.aws.account_id` for an AWS bucket or `provider_config.gcp.project_number` for a Google Cloud one. All of these fields are read-only strings.